Session transcripts in the Compliance API have content and coverage limits. Both kinds, local (on users' machines) and remote (in the cloud), leave out thinking blocks and tool definitions. Any session for which zero data retention is in effect is excluded. Local capture happens only as requests reach the Claude API, so activity that stays on the device and never reaches the API does not appear.